Two weaknesses a commerce agent review can find are third-party text read exactly as it arrives and facts remembered with no filter. In anthropics/commerce-agents, the reference answers the first by sanitizing, fencing and capping the text, and the second by validating facts against a schema and routing them through a single write filter. The commerce-builder plugin's commerce-trust-safety skill covers these in rules 1–4 and rules 12–15 respectively. The matching code is `Fence` in `commerce_common/fencing.py` for text and `commerce_common/memory.py` for memory.